**Disconnecting a tool from Claude Desktop**

When you want to disconnect an external tool from Claude in the Claude Desktop app, or otherwise manage its connector (an MCP server set up graphically), start in the sidebar with **Customize** or **Plugins**. Connectors appear in one of two places from there. Look first for the **Connectors** tab, and in its absence check the section named **Your plugins**.